**Q: What do I have to set up to see traces from a Managed Agents self-hosted sandbox?**

Two things are needed. First, set up Anthropic SDK OpenTelemetry tracing in the process that runs the environment worker, the component that runs tools in your sandbox and emits spans in the Python, TypeScript, and Go SDKs. That means installing the SDK, registering a tracer provider (the object that creates spans and passes them to your exporter), pointing an OTLP exporter at your platform, and configuring the SDK's options.

Second, let network traffic leave the sandbox for your observability platform or OpenTelemetry Collector.

Once spans arrive, you can follow a tool result into the Claude API: when the worker sends one, the API span for that request appears nested under the matching SDK span.